**Building a meeting summary feature on the Claude API**

A product that shows users the insights and risks from a meeting needs an endpoint with four steps. It loads the transcript from the database, hands that text to Claude under a system prompt like "extract insights and risks," writes the output back to the same database row, and sends it to the user interface. The second step needs no new mechanism. It is the ordinary `messages.create` call that a first script makes, with a model, a token limit and messages, placed inside the endpoint's route handler.